`allow_package_managers` and `allowed_hosts` can be combined in the `networking` value of a Claude Managed Agents (beta) cloud environment, the configuration for an agent's sandbox:

```json
{
  "type": "limited",
  "allowed_hosts": ["api.example.com"],
  "allow_package_managers": true
}
```

Here `allowed_hosts` admits `api.example.com`, and `allow_package_managers` adds the package manager hosts, a set of public registries and code hosts that Anthropic maintains and can change. The value fits an agent that installs packages and needs a single external host. Access is granted by host, not by operation, so uploads such as `git push` to an allowed code host are also possible.